**400 error when forcing my tool with `tool_choice`**

*My tool has `"allowed_callers": ["code_execution_20260120"]`. I named it in `tool_choice` to make Claude's code call it and got an HTTP 400. Why?*

`tool_choice` can't force a programmatic call to a particular tool. Programmatic tool calling on the Claude API is where Claude invokes tools from code in the code execution container, and `allowed_callers` says who may call a tool. When `tool_choice` names a tool whose `allowed_callers` lacks `"direct"`, the API returns an `invalid_request_error` with status 400.

There are two fixes. You can add `"direct"` to the tool's callers:

```json
"allowed_callers": ["direct", "code_execution_20260120"]
```

Alternatively, take the tool out of `tool_choice` and let Claude call it from code.